**Six labels in the Console, four values in the API. Is my enum incomplete?**

*I generated an enum from `status.type` for our Enterprise Frontier Safeguards buckets on Amazon S3, and it's two entries short.*

Your enum is complete. For a customer-owned S3 bucket in Enterprise Frontier Safeguards (EFS, in beta), the Admin API returns four lifecycle values: `pending_configuration`, `available`, `active`, and `draining`. The Claude Console shows them as **Needs setup**, **Ready**, **Active**, and **Draining**.

The other two Console statuses depend on a second field inside `status`:

- **Failed last check** appears when the type is `available` or `active` and `healthy`, the result of the latest check, is `false`.
- **Deleting** appears when the type is `draining` and `removal_started` is `true`, meaning a delete has begun.